Install, authenticate, verify scope: three steps, usually done in minutes, are all it takes to adopt a ready-made integration. Because another party keeps it up to date, it outlasts changes to the vendor's API and leaves the business with no custom code that can fail. That is why a Claude connector or MCP server listed in the Claude connector directory or the MCP registry always ranks first, as long as it meets the need, in the build-connector skill of Anthropic's Small Business plugin.